Calling Delete project is the middle step of three when a Claude Enterprise organization uses the Compliance API to remove a project in the new projects experience (one ongoing conversation, marked `is_coordinated: true`). Step one exports whatever must be kept from the project's sessions, its attachments, and its owner's chats. Step three confirms that the delete took effect. The export has a known gap: the session list can leave out some older sessions, and the delete can still remove them. The call needs the `delete:compliance_user_data` scope and cannot be undone.